Reviewing a deployment file for a car wash chain's membership agent, a developer notices that a colleague added the Claude API key to the machine that answers the agent's lookups. The colleague assumed that sending answers back would need it.

The line can be removed. In a self-hosted sandbox for Claude Managed Agents (beta), the environment key authorizes the worker to post the results of custom tools, the tools that your own code runs. The Claude API key stays off the worker host. With the Python SDK, the client is built from the environment key:

```python
import os
from anthropic import AsyncAnthropic

environment_key = os.environ["ANTHROPIC_ENVIRONMENT_KEY"]
client = AsyncAnthropic(auth_token=environment_key)
```

One platform differs. On Claude Models on Google Cloud (Anthropic managed), you write your own worker, and it uses Google Cloud credentials in place of the environment key.